On a first-time setup of the self-hosted Claude Managed Agents Compose stack (development only), a single missing entry in `.env` can stop `docker compose up` before the stack starts. Adding the entry and rerunning `docker compose up --build -d` solves it. Someone upgrading a stack that already exists must leave the entry out and use the dedicated upgrade fix for that missing variable. The error reads `required variable CMA_PG_USER is missing a value`, and the entry for a fresh install is:

```text
CMA_PG_USER=cma_server
```